**Usage and cost reports in the Anthropic Java SDK, 3.22.0 and 3.25.0**

The usage and cost reports were extended twice in the Anthropic Java SDK. Version 3.22.0 (2026-12-14) added chat and session tags to them and put Claude Meetings in their product filter. Version 3.25.0 (2026-12-18) added Claude Science to that filter. Release 3.22.0 also added `allow_on_chats_and_sessions` to Project tag keys.